A freelance developer spends her days in two modes. Sometimes she is at the terminal trying things against Claude by hand, and sometimes her code runs unattended on a server. She would like to never again copy a secret string from a web page into an environment file, in either mode.

Anthropic pairs two mechanisms on the Claude Platform for this. Unattended workloads use Workload Identity Federation (WIF), which issues short-lived, scoped credentials at request time based on an identity the workload already has. Interactive sessions use this command:

```
ant auth login
```

According to Anthropic's June 17, 2026 announcement, with WIF for workloads and `ant auth login` for interactive sessions, developers never have to handle a static API key when building with the Claude Platform.